Two shortcuts turned up in code review at a board game publisher. The script that labels Claude projects by game title saves a flag to disk saying that free text is accepted, and it lowercases and trims project IDs before storing them.

Both should go. The script uses project tags through the Claude Admin API (beta, header `ce-project-tags-2026-10-09`), where the label name is a tag key. The saved flag is the key's `allow_any_value`, and it shouldn't be kept between runs: an organization owner can switch the key between **Predefined values only** and **Any value** in claude.ai at any time. Each run should read the setting afresh.

A project ID is an opaque string, so the script shouldn't parse, shorten or change its case. It goes into `/projects/{claude_project_id}/tags`, under `https://api.anthropic.com/v1/organizations/apps`, exactly as it was received.